The `customize` skill of the privacy-legal plugin (in Anthropic's anthropics/claude-for-legal repository) lists four trigger phrases in its description: "change my [thing]", "update my profile", "edit my playbook" and "customize". It is meant for adjusting risk posture, escalation contacts, the data processing agreement (DPA) playbook, privacy policy commitments, the privacy impact assessment (PIA) house style, the data subject access request (DSAR) process or matter workspace paths in the user's privacy practice profile.